Jonas, a web developer at a bike shop chain, has three jobs for the afternoon: a chain of steps where each builds on the last, two edits to one file, and a typo fix. He wonders whether to farm them out in Claude Code.

Anthropic's Claude Code subagents guide advises keeping all three in the main conversation rather than using subagents, the isolated Claude instances with their own context windows. For sequential, dependent work, where step two needs the full output of step one, a single session is usually cleaner than a relay of subagents passing state through files. Two subagents editing the same file in parallel is, in the guide's words, "a recipe for conflict." For small tasks like a quick fix or a focused question, the overhead of delegation outweighs the benefit.